# Decision Guide: Which Microsoft Account to Connect to Claude

Claude's Microsoft 365 connector accepts one Microsoft account at a time, so a person with both a personal account and a work or school account has to choose.

**Start with the plan.** The connector itself is offered on all plans: Free, Pro, Max, Ultra, Team, and Enterprise. The personal account option is offered on Free, Pro, Max, and Ultra.

**Next, list the data you need.** The connector lets Claude search, analyze, and act on Outlook email, the calendar, and OneDrive files. SharePoint and Teams come only with a work or school account.

| Need | Account to connect |
|---|---|
| Email, calendar, and files in your personal Microsoft account | Personal account (Free, Pro, Max, Ultra) |
| Company or school documents in SharePoint | Work or school account |
| Teams conversations | Work or school account |

**Choose the work or school account for research across shared documents.** With it, Claude searches any SharePoint site or shared drive you have permission to access, including team sites, communication sites, document libraries, and shared OneDrive folders. It can also analyze OneDrive files with no manual upload, pull together information spread over several locations, and analyze trends across multiple documents.

**Know what happens with Teams messages.** Sending them requires write tools, which an admin enables. On Free, Pro, Max, and Ultra, outside "Automatically approve" mode, Claude asks by default before it uses the Teams message tools. You can choose Always allow for them, as for any other tool.